**We have a few thousand Claude Academy enrollments. Can I set `limit=5000` and grab them in one shot?**

No. On the Admin API's `GET /v1/organizations/academy/enrollments`, `limit` ranges from 1 to 1,000, and a page holds 20 enrollments when you leave it out. A few thousand enrollments take several requests.

Each response has a `next_page` value. Send it as the `page` parameter of the following request, along with the same filters and order that you used before:

```
GET /v1/organizations/academy/enrollments?limit=1000
GET /v1/organizations/academy/enrollments?limit=1000&page=<next_page from the previous response>
```

Stop when `next_page` is `null`, which marks the last page. Send the requests one at a time, since this endpoint has its own rate limit.